`events/poll` is the method for the poll delivery mode of MCP Events (Beta). The client sends the event name, arguments and a cursor, `null` on the first call. The server returns events, a cursor and `nextPollMs`, its recommended interval. The client waits that long, then polls with the returned cursor.

```
events/poll {name, arguments, cursor: null}
-> {events: [], cursor, nextPollMs}
(wait nextPollMs)
events/poll {name, arguments, cursor}
-> {events: [occurrence], cursor, nextPollMs}
```

The server holds no per-client state, so poll suits stateless and serverless servers and simple clients.